No fix can win back points that were never lost. A developer iterating on a Claude-powered app against an eval can use this before running anything: count the cases where the targeted failure behavior appears, then total what it costs them on the metric. A behavior seen in few cases, or costing little in each, caps the possible improvement at a small number. That total is the upper bound on the fix's gain for the hill-climbing round.